**Q: I'm new to this and don't really say "tear sheet." If I ask for a company one-pager before a sales meeting, is the S&P Global skill supposed to pick that up?**

Yes. The `tear-sheet` skill in the S&P Global plugin, from Anthropic's anthropics/financial-services repository, is meant to trigger on several everyday phrasings: tear sheet, company one-pager, company profile, fact sheet, company snapshot or company overview document. It applies especially when a specific company name or ticker is mentioned. Its description also covers equity research summaries, M&A company profiles, corporate development target profiles, sales/BD meeting prep documents, and any concise single-company financial summary. A one-pager for a sales meeting matches two of those triggers at once.